**Do I need a partial JSON parser for streamed browser calls?**

*I'm wiring streaming into a browser executor for Claude. Should I plan on handling half-finished arguments for `navigate` or `type`?*

You won't receive fragments for those calls. The browser use tool supports whole-input streaming only: when you stream a Messages API response, each member of `browser_toolset_20260801` has its `input` delivered in a single, complete `input_json_delta` event. A URL or a string to type therefore shows up all at once. Don't try to change this with the `fine-grained-tool-streaming-2025-05-14` beta header, because a request that sends it along with the browser toolset is rejected with an `invalid_request_error`.